**Q: Does anything trim whitespace from string arguments in Claude API tool calls? And how are arrays supposed to be written?**

The system prompt that the Claude API builds for requests with `tools` addresses both points in its instructions to the model:

```text
String and scalar parameters should be specified as is, while lists and objects should use JSON format. Note that spaces for string values are not stripped. The output is not expected to be valid XML and is parsed with regular expressions.
```

Spaces in string values are left in place. Strings and other scalar (single-value) parameters are given as is, whereas arrays and objects are written in JSON format. The last sentence tells the model that regular expressions parse its output, which doesn't have to be valid XML.